**SRE here. Do any of the usual observability tools plug into Claude API usage, or am I building an exporter?**

You can skip the exporter. Three observability platforms have ready-to-use integrations that monitor Claude API usage and cost with no custom code:

- **Honeycomb** offers advanced querying and visualization through OpenTelemetry.
- **Grafana Cloud** has an agentless integration for LLM observability, with out-of-the-box dashboards and alerts.
- **Datadog** provides LLM Observability with automatic tracing and monitoring.

Grafana Cloud fits if you want no agent and prebuilt dashboards, Honeycomb if you want OpenTelemetry-based querying, and Datadog if automatic tracing is the priority.